**Sending a tool's result and fresh context together**

Your application has run a tool for an agent in Claude Managed Agents (beta) and also wants to pass along revised constraints. One request can carry both: the tool result event comes first, and the `system.message` event, on a model that supports it, trails behind. If the session has async tools, a `user.message` with the system message after it can be accepted too. These placement rules hold while the session is idle with the stop reason `requires_action`.